An eval that cannot detect the change a team is making to its Claude app, such as a prompt rewrite, fails a basic test of health. Four other areas matter too: how the task, the harness and the grader are designed, and metrics hygiene. The same items guide building the runner, grader and cases, vetting an eval that already exists, and a last review ahead of the first full paid pass. Together they form the eval health checklist.